**Which stream methods do I need to learn?**

*Learning Go and the Claude API at the same time, so go easy. What's the short list of calls on the object that `client.Messages.NewStreaming` returns, and in what order?*

Four methods drive a stream in the Claude API Go SDK:

- `Close()` is deferred right after the stream is created.
- `Next()` is the condition of your `for` loop.
- `Current()` gives you the event inside the loop.
- `Err()` tells you, after the loop, whether the stream failed.

```go
stream := client.Messages.NewStreaming(ctx, params)
defer stream.Close()

for stream.Next() {
    event := stream.Current()
    _ = event // handle the event here
}
if err := stream.Err(); err != nil {
    log.Fatal(err)
}
```

In this skeleton `ctx` is a context and `params` is an `anthropic.MessageNewParams`.